The memory store directory in a self-hosted Claude Managed Agents sandbox is not a live mount. A memory store is a beta collection of text documents kept across sessions, and on self-hosted infrastructure your environment worker downloads each attached store into the sandbox before the agent's tools run. The worker then keeps that copy in sync with the store. Two platforms don't support memory stores for sessions on self-hosted environments: Claude Platform on AWS and Claude Models on Google Cloud (Anthropic managed).